# Worked example: planning a WinForms app that captures raw media with the Zoom Video SDK for Windows

A developer wants a WinForms desktop application that runs a Zoom video session and captures its raw audio and video. The `video-sdk/windows` skill in the partner-built Zoom plugin for Claude supplies what is needed to plan it.

**Step 1: check the feature list.** The skill lists raw audio/video capture as a feature of the Zoom Video SDK for Windows and names PCM and YUV I420 as the formats. Full video session control is also listed, which covers running the session. Should the project grow, the same list includes raw media injection (virtual audio/video), along with cloud recording and live streaming.

**Step 2: find the approach for the framework.** The skill gives one approach for each UI framework:

| Framework | Approach |
|---|---|
| Win32 | Direct SDK + Canvas API |
| WinForms | C++/CLI wrapper + Raw Data |
| WPF | C++/CLI wrapper + BitmapSource |

For WinForms, the developer needs a C++/CLI wrapper, the layer that lets .NET code use a native C++ library, and works with raw data. A switch to WPF would keep the wrapper but use BitmapSource. A switch to Win32 would mean using the SDK directly with the Canvas API.

**Step 3: gather references.** The WinForms guide is option 2 in the skill's `examples/dotnet-winforms/README.md`. For sample code, the skill points to the GitHub repository `zoom/videosdk-windows-rawdata-sample`. For Zoom's own documentation of the Windows Video SDK, it links to https://developers.zoom.us/docs/video-sdk/windows/.